**Telemetry URL with a query string rejected. Why?**

*Claude for Government. I tried to save a collector address containing `?` and it was refused. A colleague's similar address from months ago is still in place.*

That comes from a breaking change in Claude for Government release 2026.09.02.1. The "Telemetry endpoint" setting, under Config > Compliance and telemetry, began refusing any address that products can't use, such as one that includes a password or a `?` query. Remove those parts and save again. Your colleague's address is still there because an address that was already saved is checked only when the setting is next changed, so it will face the same check at its next edit.